A startup's platform engineer is asked to "get Claude into Slack" by next sprint. He begins sketching a small service that needs a server, token storage, tools and some way to remember instructions.

What he is sketching is a Slack bot built on the Claude API. Such a bot is software that his team writes and hosts. It calls the API with the team's key, holds its own Slack tokens, and has the tools and memory the team codes into it. The alternative is Claude Tag, Anthropic's hosted Slack app, which takes care of the parts he would otherwise build: hosting, credentials, customization, and governance and billing. With Claude Tag, each thread gets a Claude Code session, an admin gives Claude connections to the team's tools, and access controls and spend limits are set in claude.ai admin settings.